**Why every Claude workspace can use the same AWS KMS key**

If all workspaces in an Anthropic organization are able to use one AWS KMS key, that is the expected result of the key policy from customer-managed encryption key (CMEK) setup. The policy makes no distinction between the organization's workspaces. Administrators who want a smaller set can opt into a key policy condition listing the allowed workspaces, after which unlisted ones can't use the key. That condition belongs in the policy statement named `AllowAnthropicCMEKCrypto`.